Priya maintains a large backend service and spends her day at the command line. She is tired of copying files into a chat window, pasting suggestions back, and running tests herself. She wants an assistant that works where her code lives.

Claude Code is Anthropic's product for agentic coding, meaning the AI takes actions on the code as well as discussing it. According to Anthropic's coding solutions page, Claude Code brings the Fable 5.1 model to the terminal. It has deep codebase awareness, and it can edit files and run commands directly in the developer's environment.

Those abilities match Priya's complaints. Codebase awareness addresses the copying of files into a chat. Direct file edits address the pasting back. Running commands in her own environment addresses the manual step of executing things after each change.